To see what an approval policy for GitHub pull requests would decide, a team using Claude Ship, Anthropic's beta product of November 23, 2026, can begin with a setting that reports those decisions. Billing still applies while it runs, with the agents charged on tokens through usage credits. This starting option for the Claude Approvals agent is called observe mode.